**Q: So if my main need is one central place for background context across many chats, a Claude Project is the best fit?**

Yes. Anthropic's guide "Skills explained" (March 5, 2026) lists centralized context as what Projects, self-contained workspaces with their own chat histories and knowledge bases, are best for. Its comparison table assigns a best use to each of the other four building blocks too. Skills, folders of instructions, scripts and resources, are best for specialized expertise. Prompts are best for quick requests. Subagents, assistants with their own context windows and tool permissions, are best for specialized tasks. MCP, the Model Context Protocol, is best for data access.